**Does offering EFS to customers mean learning a different API on each cloud?**

No. Enterprise Frontier Safeguards (EFS) lets your eligible customers use supported Claude models while their safety data sits in a bucket that you or they hold. For customer traffic, the Messages API is the only API listed as supported, and its status is beta on each of these five platforms:

- Claude API
- Claude Models on Google Cloud (Anthropic managed)
- Amazon Bedrock (bedrock-runtime)
- Claude Platform on AWS
- Claude Models on Google Cloud (Google managed)

The supported models and setup steps vary between platforms, so check both for yours. Your company also needs Anthropic's approval to offer EFS.